On her first week at a new job, Lena hears that teammates manage releases by talking to Claude, and she wants to know what setup it takes and whether she has to learn special commands.

The LaunchDarkly plugin from the Claude plugin marketplace takes three steps. Lena installs the plugin, signs in to LaunchDarkly when prompted, and then asks Claude for what she needs. Ordinary sentences work. The plugin's listing offers examples such as "Which flags are stale and safe to remove?" and "Roll out new-checkout to 10% of users in production." When she already knows which skill she wants, she can call it directly, because skills are also available in this form:

```
/launchdarkly:<skill-name>
```

She replaces `<skill-name>` with a skill's name. For the configs-targeting skill, which sets the rules for which variations serve to which users, she would type:

```
/launchdarkly:configs-targeting
```